**`--platform linux/arm64` in the long-horizon coding agent demo**

The `--platform linux/arm64` flag is required when building the Docker image for `anthropics/riv2025-long-horizon-coding-agent-demo`, an archived demo that builds full-stack applications from GitHub issues. Its LEARNINGS.md gives the reason: AWS Bedrock AgentCore runs on Graviton, so the image must be ARM64. The command to use every time is:

```bash
docker build --platform linux/arm64 -t <ECR_URI>:latest .
```

`<ECR_URI>` stands for the ECR repository URI shown by `make show-config`. Leaving out the flag yields an amd64 image that fails to start silently, and neither GitHub nor CloudWatch shows an error.